`dd-checklist`, the due diligence checklist command in the private-equity plugin of Anthropic's anthropics/financial-services repository, takes a company name as its argument. Its front matter declares the hint:

```
argument-hint: "[company name]"
```

The command tells Claude to use the company name when one is supplied. When no name is given, Claude is instructed to ask the user for the target company and for the deal details.